Claude for Teachers treats the person who creates the account as the "Controller" of the data submitted, meaning that person controls how it is used and may access or delete it at any time. Anthropic is the "Processor": it handles the data on the account creator's behalf, only as instructed and only to provide the Claude service. Anthropic does not train its models on inputs or outputs from this offering. Educators keep all rights to their inputs and own their outputs.